A nightly job at a freight-brokerage firm obtains new Slack tokens and needs to swap them into the logins its agent uses. The developer copied the code that first stored each login and kept the vault ID as the first argument.

That is the wrong shape for an update in the Claude Managed Agents (beta) Java SDK. A vault stores MCP server credentials, and `credentials().create` does take the vault ID first. Rotation with `credentials().update` puts the credential ID first instead, and the vault ID moves into the builder through `.vaultId(...)`:

```java
client.beta().vaults().credentials().update(credential.id(),
    CredentialUpdateParams.builder()
        .vaultId(vault.id())
        .auth(BetaManagedAgentsMcpOAuthUpdateParams.builder()
            .accessToken("xoxp-new-...")
            .expiresAt(OffsetDateTime.parse("2026-05-15T00:00:00Z"))
            .refresh(BetaManagedAgentsMcpOAuthRefreshUpdateParams.builder()
                .refreshToken("xoxe-1-new-...")
                .build())
            .build())
        .build());
```

The job therefore needs both IDs on hand for each login it rotates: the credential's and the vault's.